A workshop instructor, Chloe, hosts a zipped Claude Code plugin on a web server. Her students currently download it, find the file, and type its local path, and someone always gets lost along the way. They need it just for the class exercise.

Claude Code can fetch the archive itself. The `--plugin-url` flag fetches a plugin `.zip` archive from a URL for the current session only:

```bash
claude --plugin-url https://example.com/plugin.zip
```

For an exercise with two plugins, Chloe has two ways to write the command. She can repeat the flag, or she can pass space-separated URLs inside a single quoted value:

```bash
claude --plugin-url https://example.com/a.zip --plugin-url https://example.com/b.zip
claude --plugin-url "https://example.com/a.zip https://example.com/b.zip"
```

Students paste one line, and the plugins apply to that session alone.